`oauth_scope` is a read-only String attribute on each item of the `anthropic_federation_rules` data source in the Anthropic Terraform provider. It contains the OAuth scopes granted on the token that is minted via the federation rule. When there are several scopes, they appear together in the one string, separated by spaces, rather than as a Terraform list.